**I assumed every secret for self-hosted Claude Managed Agents is an environment variable. Which variables hold the certificate, bearer token, and client secret for short-lived gateway tokens?**

With `inference.credentials.supplier: oauth_exchange`, these secrets sit in files, and the settings hold their paths. Which path is required depends on the auth type that you choose:

- `mtls` to the assertion callback: `inference.credentials.assertion.auth.cert_file` for the client certificate and `inference.credentials.assertion.auth.key_file` for its private key.
- `bearer_file` to the callback: `inference.credentials.assertion.auth.token_file`.
- `client_secret_basic` or `client_secret_post` at the OAuth token endpoint: `inference.credentials.exchange.auth.secret_file`.

```yaml
inference:
  credentials:
    assertion:
      auth:
        type: bearer_file
        token_file: /run/secrets/callback-token
```

Variables such as `CMA_INFERENCE__CREDENTIALS__EXCHANGE__AUTH__SECRET_FILE` exist, but they also take a path and not the secret.